A conversation can leave Claude Fable 5.2 for another model through a router, a retry in the client, or a fallback after a classifier refusal. No error results: the API removes whichever thinking blocks the new model can't read and doesn't charge for those input tokens. To see which blocks were removed, add the `thinking-binding-controls-2026-08-01` beta header and inspect `input_transformations`, where every such block is listed with `reason: "model_binding_mismatch"`.